Every month, an associate on a value-creation team gets financial reports from six companies his fund owns. Some arrive as spreadsheets and others as PDFs. He needs to see which companies are missing their budgets and give the partners a quick summary.

The Valuation Reviewer plugin in the Claude marketplace includes a skill for this called `portfolio-monitoring`, which tracks and analyzes portfolio company performance against plan. It ingests monthly or quarterly financial packages in Excel or PDF form, so both of his file types are covered. From those packages it extracts key performance indicators (KPIs), flags variances to budget, and produces summary dashboards. The flagged variances show him where results departed from budget, and the dashboards give him the summary for the partners.